When an agent misbehaves and you want to see what happened in its session, parsing the raw event stream yourself is not the first step. Claude Managed Agents sessions can be inspected with no code at all, provided you are a Developer or an Admin, since the tool is open to those two roles only. In the Console sidebar, choose **Managed Agents** and then **Sessions** to reach the Console session viewer.